**Q: Does the clinic setup interview let me review my answers afterward?**

It does. Once the practice profile (the clinic's configuration file) is written, the cold-start-interview skill in Anthropic's claude-for-legal legal-clinic plugin directs Claude to bring several things back to the professor. First comes the supervision style you picked, whether formal queue, flags or lighter-touch, with an explanation of what it means in practice and the question "Right call?" Next is the practice-area templates table, which lists the documents `/draft` will know how to start, followed by "Missing anything?" Claude is also told to offer a preview of `/ramp`, the student onboarding command, walking you through it as though you were a new student.